Shown once and valid for 365 days from creation: those two limits apply to the secret that belongs to a Claude Code self-hosted environment, a public beta feature on Team and Enterprise plans that runs cloud sessions on your organization's infrastructure. Because claude.ai doesn't show the value again, copy it while the creation wizard is on its second step. A secret that goes missing has to be replaced. In the admin UI the environment secret goes by the name environment key, so the button to look for is **Copy environment key**.